At an academic medical center, one innovation lead fields requests from genomics researchers, trial designers, software developers and staff who review insurance approvals. She wants to know whether Anthropic addresses any of these groups.

Anthropic enhanced its healthcare and life sciences offerings with Agent Skills, folders of packaged domain expertise, for researchers, clinicians and healthcare developers. Bioinformatics bundles cover scVI-tools and Nextflow deployments for managing genomic pipelines and single-cell RNA sequencing. Clinical trial protocol generation accelerates protocol development for clinical research. Scientific problem selection helps researchers identify and frame impactful research questions. FHIR development helps developers write more accurate code for health data interoperability. Prior authorization review cross-references coverage requirements, clinical guidelines and patient records, which Anthropic says cuts administrative burden and accelerates patient access to needed care.